A 401 from the Claude Admin API's IP allowlist endpoints (beta) points at the credential: missing, invalid, scoped to a workspace, or created for a parent organization instead of in one of its organizations. A plain 403 says the Enterprise Admin API key lacks the scope, or the linked account's role can't manage the allowlist. A 404 has several causes: no beta header (`anthropic-beta: admin-ip-allowlist-2026-10-22`), an access token without `org:admin`, or a credential that doesn't match the organization type. Individual Claude Console accounts and organizations that can't use the endpoints get 404 too.